**Q: Am I right that the Automations.app Sheets plugin for Claude has something for ARRAYFORMULA problems? I've got a formula that's supposed to fill a whole column and it won't behave.**

You're right. Google Sheets Skills - Automations.app, listed in the Claude marketplace, includes a skill named google-sheets-array-formulas. According to the listing, it is for designing and troubleshooting spilling formulas in Google Sheets, meaning formulas whose results extend beyond the cell that holds them. It covers both writing new ones and fixing existing ones. The approaches it names are ARRAYFORMULA, FILTER, MAP, or simple scalar formulas, so its scope includes plain single-value formulas as well as the array functions.